"Is this only for the Python people?" asks a backend engineer at a cycling race statistics site. The site's results engine is Java and its public pages are PHP, and both need Claude to crunch lap times in a code session that keeps its state.

The relevant piece is `code_execution_20260120`, the version of the Claude API's code execution tool that added REPL state persistence. On June 18, 2026, support for it arrived in seven SDKs: Python, TypeScript, Go, Java, Ruby, PHP and C#. The Java engine and the PHP pages were therefore both covered. Each sets the tool's `type` to `code_execution_20260120`, and no beta header was required.

The model also has to qualify. That tool version was available on Claude Sonnet 4.5 and newer, Claude Opus 4.5 and newer, Claude Fable 5 and Claude Mythos 5.